A security reviewer going line by line through Claude's tool output notices that five quick flicks of the wheel carry her much further than five slow ones. She wants every notch to travel an identical distance so she can predict where she lands.

This is wheel acceleration in Claude Code's fullscreen rendering, the research-preview mode with mouse support. Apart from the base scroll speed, Claude Code raises the scroll rate when the wheel spins quickly, so a fast spin covers more ground than the same number of slow notches.

To get a constant rate per notch, she sets `wheelScrollAccelerationEnabled` to `false` in `settings.json`:

```json
{
  "wheelScrollAccelerationEnabled": false
}
```

The setting requires Claude Code v2.1.174 or later. It is separate from `CLAUDE_CODE_SCROLL_SPEED`, the environment variable that multiplies the base distance.